At a consumer goods company, operations lead Farid Haddad looks after the analysts' access to Claude. He heard that Enterprise billing had moved to a consumption model and assumed the credits his team relied on had been withdrawn, so he began drafting a memo telling analysts to ration their work.

The memo was unnecessary. His organization's members hold Standard and Premium seats, so it is on an older seat-based Claude Enterprise plan with per-seat usage limits. Organizations on these plans have usage credit options, and those options remain in place, along with the seat types and limits, until the organization migrates to the current usage-based billing model. The Claude Help Center article "Manage usage credits for Team and seat-based Enterprise plans" explains how the credits work. Farid should still plan ahead, because the seat-based billing model cannot continue past the next contract renewal.